An editor moved to a new Mac using a zip file from Claude Desktop. One book project arrived with all its manuscripts, another arrived with none, and a file she knew well now ends in `.txt`.

The export in Claude Desktop on third-party (3P) moves a project's files only under two conditions. The project's folder must be directly inside the **Projects** folder of the user's Claude files folder, by default `~/Claude/Projects`, and it must hold no more than 10,000 files and folders. If she chose more than one folder there for a project, only the first folder's files move. Hidden files and symbolic links don't move, and some files arrive under another name, such as `CLAUDE.md.txt`.

For the project whose folder was elsewhere, she copies the folder herself and chooses it again, or asks her administrator to copy her data.